To pick a setting for Amazon Bedrock credentials in Claude Code, look at what your refresh command does with its result. A command that prints AWS credentials as JSON, without storing them in your `.aws` directory, belongs in `awsCredentialExport`. One that updates the `.aws` directory, which Claude Code then reads, belongs in `awsAuthRefresh`.